`MEDIA_DATA_OPTION` is the Zoom RTMS enum that describes how audio and video streams are arranged. Besides 0 `UNDEFINED`, the RTMS data types reference of the Zoom plugin for Claude (anthropics/knowledge-work-plugins) gives it two audio values and two video values:

```
1  AUDIO_MIXED_STREAM              all audio combined
2  AUDIO_MULTI_STREAMS             per-participant audio
3  VIDEO_SINGLE_ACTIVE_STREAM      active speaker video
4  VIDEO_SINGLE_INDIVIDUAL_STREAM  one manually selected participant video stream
```